**Design note: a code maintenance agent in our TypeScript service**

*Decision.* We will build the agent on the Claude Agent SDK. The requirement is Claude Code's agent embedded in our own application and running in a process we operate, which is the case this SDK covers for TypeScript and Python. The library runs the Claude Code binary, so tools, permissions, sessions, and hooks come with it.

*Tools and approval.* The built-in tools already read, write, and edit files, run commands, and search the web. Permissions control which tools run automatically and which need approval. We plan to let file reads run automatically and to require approval for edits and commands.

*Our own logic.* Hooks run custom code at key points in the agent lifecycle, so our logging will go there. Focused subtasks, such as reviewing a single module, will be handed to subagents, the specialized agents that the SDK can spawn.

*Configuration.* Skills, commands, and memory load automatically, the same as in Claude Code, from two places:

```
.claude/      (in the project)
~/.claude/    (in the home directory)
```

Both locations are read, so whoever sets up the machine that runs the service should look at the contents of `~/.claude/` as well as the project directory.

*Reuse.* A second team wants the same review setup. A plugin packages skills, agents, hooks, and MCP (Model Context Protocol) servers together, and the SDK loads plugins by local path. We will bundle the shared pieces as one plugin and have each service load it from its path.